An admin adds a new skill and a custom instruction for her finance team's Slack channel, then tests them in a thread that Claude has been working in since morning. Nothing seems different, and she suspects the change failed to save.

In Claude Tag, Claude working in Slack, a running thread isn't told about configuration changes made after it started. That includes a new connection, plugin, skill, repository grant, or custom instruction. A new thread starts from the current configuration of its scope, the level at which access is set.

To see her change, she starts a new top-level thread in the channel and tags `@Claude` there. Connectors, which reach into the team's own systems, are enforced on each request, so one added mid-thread does work in the old thread once someone asks Claude to use the service by name.